While reviewing a colleague's pull request, a platform engineer notices a header containing a date on a call that fetches one user's membership in a Workspace. He wonders whether the request must carry it or whether it can be dropped.

The call goes to the Claude API's Get Workspace Member endpoint, and the header is `anthropic-version`. For this endpoint it is an optional string. The documented example request does include it, with the value `2026-10-21`:

```bash
curl https://api.anthropic.com/v1/organizations/workspaces/$WORKSPACE_ID/members/$USER_ID \
    -H 'anthropic-version: 2026-10-21' \
    -H "Authorization: Bearer $ANTHROPIC_API_KEY"
```

His colleague's code therefore matches the documented example if it sends `anthropic-version: 2026-10-21`, and the reviewer can note that Get Workspace Member lists the header as optional.